# Worked example: a document, a search result and a question in one Claude message

Suppose a gardening assistant built on the beta Claude Messages API (`POST /v1/messages`) has a short text guide and one search hit. Both fit into a single `user` message:

```json
{
  "role": "user",
  "content": [
    {
      "type": "document",
      "source": {"type": "text", "media_type": "text/plain", "data": "Water tomatoes in the morning."},
      "title": "Tomato care",
      "context": "Notes from the garden club",
      "citations": {"enabled": true}
    },
    {
      "type": "search_result",
      "source": "garden-notes",
      "title": "Mulching",
      "content": [{"type": "text", "text": "Mulch keeps soil moist."}]
    },
    {"type": "text", "text": "How do I keep tomatoes from drying out?"}
  ]
}
```

The document uses the plain-text source. Four other sources could replace it: `"base64"` with `data` and `media_type: "application/pdf"`, `"content"` with a string or an array of text and image blocks, `"url"` with a PDF `url`, or `"file"` with a `file_id`. Its `title` (1 to 500 characters), `context` (at least 1 character) and `citations` config with the `enabled` boolean are all optional.

The search result supplies `source` and `title` as strings and `content` as an array of text blocks. A `citations` config could be added to it too.

The closing text block needs a `text` of one character or more and may carry `citations`. Adding `cache_control` to it would create a cache control breakpoint there. The same optional field is accepted on the document and the search result, and on image blocks.